A UK user of Claude with a complaint about illegal content safety duties, content reporting obligations, freedom of expression and privacy, or proactive technology used by Anthropic in breach of its Terms of Service can report it as non-compliance with UK OSA duties, following the instructions in "Report a concern." Someone in Australia who wants to report non-compliance with the DIS Standard uses "Report a Concern: Australian DIS Standard compliance." EU users looking for the single point of contact under the DSA should read "Designated point of contact for users in the EU."